**How do I tell whether a task calls for dynamic workflows in Claude Managed Agents? I have two candidates: fixing one failing test, and going through 600 customer interview transcripts for recurring themes.**

Look at breadth. Dynamic workflows are for jobs too broad for a single agent, such as going through hundreds of documents or drawing on many sources. With the feature enabled, the agent runs many agents in phases as a background workflow run.

Your 600 transcripts match that use case directly. The failing test is one narrow task and lacks the breadth the feature is meant for. For the transcript job, set `workflows: {type: "enabled"}` inside the agent's `multiagent` object and add a system-prompt line that says when to start a run.